Claude Opus 4.7 decides for itself how much to think, but Anthropic says its thinking rate can be steered through the prompt. For more thinking, Anthropic's April 16, 2026 article suggests something like: "Think carefully and step-by-step before responding; this problem is harder than it looks." For less, it suggests: "Prioritize responding quickly rather than thinking deeply. When in doubt, respond directly." The second approach saves tokens but may lose some accuracy on harder steps.